Three years is the look-back period for expired agreements when a connected contract lifecycle management (CLM) system is searched for a vendor. That search also covers active contracts, those in negotiation or awaiting signature, and amendments and addenda. A connected customer relationship management (CRM) system supplies different details: the account's status and relationship type, related opportunities or deals, and contacts on the vendor's legal or contracts team. Both search lists are set by vendor-check, a skill in Anthropic's Legal Productivity Plugin.